Anthropic's Enterprise AI Transformation Guide for Life Sciences names six key considerations for FDA oversight of AI. They are pre-market submission requirements, clinical validation, labeling, post-market surveillance, adverse-event reporting, and managing modifications under a predetermined change control plan. The guide raises them while advising organizations to plan governance with future oversight in mind.